**Fixing `Cloud gateway sign-in was not completed`**

`Cloud gateway sign-in was not completed` with a TLS certificate mismatch is the Claude Code error for a Claude apps gateway whose certificate didn't match the pinned fingerprint after sign-in. The fix has two steps. First, the operator serves one certificate for the gateway's hostname, for example by terminating TLS once at the ingress. Then the developer runs `/login` again. If the certificate now being served differs from the pinned one, Claude Code shows the trust prompt again, with a warning that the certificate changed.